Browsing tickets, searching a knowledge base, looking up users, and running runbooks and automation tools are all tasks that can be carried out "directly from your AI workflow", in the words of one Claude marketplace listing. The listing making this claim belongs to the Risotto plugin, which connects Claude to Risotto.